To let a film festival's scheduling agent save notes about venues, a developer sketched two custom functions, one for saving a note and one for loading it. The agent runs on Claude Managed Agents through the Claude API.

Neither function is needed. A memory store (beta), a collection of text documents that outlasts a session, is mounted as a directory inside the session's sandbox once attached. The agent reads and writes it with the same file tools it uses for the rest of the filesystem. Those interactions require the agent toolset, so the developer must enable it when creating the agent.

Two setups differ. On self-hosted sandboxes the directory is not a live mount but a copy that the environment worker downloads and keeps in sync. On Amazon Bedrock there is no mounted directory, and the agent reaches the store through memory tools that the service runs.